Late in the season, a fantasy-football advisor on Claude Opus 5.6 answers a trade question with only a recap. Its Python developer had asked the API to stop after condensing history but never wrote the follow-up step.

With `pause_after_compaction` enabled in threshold compaction (beta, Claude Messages API), a successful pause has stop reason `compaction` and holds just the `compaction` block. The reply takes a second request:

```python
if response.stop_reason == "compaction":
    messages.append({"role": "assistant", "content": response.content})
    response = client.beta.messages.create(
        betas=["compact-2026-01-12"],
        model="claude-opus-5-6",
        max_tokens=16000,
        messages=messages,
        context_management={"edits": [{"type": "compact_20260112"}]},
    )
```

Two cases need extra handling. When the block's `content` is `None`, no summary was written and the original messages must be kept. When safeguards block the summary, the stop reason is `refusal`, which this check misses.